`manage-email-templates` is a skill in Email Marketing for GoHighLevel, a MakeBox plugin from the Claude marketplace. It can list the email templates held in GoHighLevel, save an email as a new template, or change the text, subject or name of an existing one. Its description says to use it when someone asks for their email templates or says "save this as a template".